**Q: Fresh out of a bootcamp and put on a Java team. How do I make `AnthropicOkHttpClient` send to Amazon Bedrock instead of the Claude API?**

Give its builder a Bedrock backend. For the `bedrock-mantle` endpoint of Claude in Amazon Bedrock, pass `BedrockMantleBackend.fromEnv()` to `.backend(...)`. The class is `com.anthropic.bedrock.backends.BedrockMantleBackend`, and `fromEnv()` finds the region through the default AWS Region provider chain. You end up with a regular `AnthropicClient`.

```java
AnthropicClient client = AnthropicOkHttpClient.builder()
    .backend(BedrockMantleBackend.fromEnv())
    .build();

Message message = client.messages().create(
    MessageCreateParams.builder()
        .model("anthropic.claude-opus-5-5")
        .maxTokens(1024)
        .addUserMessage("Hello, Claude")
        .build()
);
```

That request targets Claude Opus 5.5, whose ID carries the `anthropic.` prefix. Opus 5.5 isn't marked Open on Bedrock, so check its access criteria on the Amazon Bedrock model access page in the AWS console.